Among the key features of the Figma plugin for Claude Code, its marketplace listing names four. The plugin extracts structured design data from Figma frames, covering layout, typography and colors. It fetches design variables and tokens. It maps Figma components to an existing codebase via Code Connect. It also captures visual references for validation.